**Q: When Anthropic gathers data for training Claude, does it get behind logins or CAPTCHAs?**

No. Anthropic's policies for collecting training data say that it does not access password-protected pages and does not bypass CAPTCHA controls. These are examples of the strict policies and guidelines it operates under to minimize the privacy impact on individuals during the training process.

Some training data comes from datasets obtained under commercial agreements with third-party businesses, and Anthropic carries out due diligence on the data it licenses. These safeguards reduce privacy impact, but Anthropic still notes that training data may incidentally include personal data, since so much Internet content relates to people.